**Q: I'm new to this. If we self-host Claude Managed Agents, which pieces do we actually operate, and what executes the agent's shell commands?**

Three things are yours to run in self-hosted Claude Managed Agents: the server, the database that the server uses, and the sandboxes. The shell commands are executed by workers. A worker is a program that takes work from the server and runs the agent's shell and file tools inside one of your sandboxes, which can be a container, a VM, or another kind of sandbox. So when an agent edits a file or runs a command, the server hands out that job, and a worker carries it out in a sandbox that you operate.